**Q: Our office network blocks outgoing connections by default. What destinations do I open so that people can use the Claude API and claude.ai?**

Allow connections to Anthropic's inbound IP addresses, which serve the Claude API, Claude Console, and claude.ai, including Team and Enterprise plans.

IPv4:

```text
160.79.104.0/23
153.61.224.0/22
```

IPv6:

```text
2607:6bc0::/48
```

Two limits apply. Claude Console and claude.ai also load resources from other hosts outside these ranges. API requests made through Claude Platform on AWS or Claude Models on Google Cloud (Anthropic managed) go to the cloud provider's endpoint, so these addresses don't apply to them.